**We lowered effort and moved to a faster Claude model. Median latency dropped, yet our slowest tasks still drag on. Did we tune it badly?**

Not necessarily; those levers do a different job. Effort, model selection and turning thinking off shorten the typical Claude API task and its p90, the time within which 90 percent of tasks finish. None of them puts a bound on the slowest tasks, the p99. For that tail, the levers are limits, retries and hedges. Limits include `max_tokens`, a cap on calls per task and a task timeout. Find out why the slow tasks are slow first, because the cause decides which of these levers fits.